**Why an agent opens `SKILL.md` first**

A user asks an agent running `claude-sonnet-5-5` to audit a notebook, and the request matches the description of a skill in the mounted GitHub repository. The model calls the built-in `read` tool on that skill's `SKILL.md`, then does what the file says, using the reference files and scripts that the skill includes. Claude Managed Agents (beta `managed-agents-2026-04-01`) handles skills discovered from a repository this way on Anthropic-hosted `anthropic_cloud` environments. The two-step sequence is the read-then-follow protocol.